It's late, and Marta, an operations engineer, has a freshly issued GitHub token that a running Claude agent session needs for its repository. She has a terminal, an API key and the two IDs, and wants a single command.

The Claude API's Update Session Resource endpoint, in the Managed Agents beta, does this from curl:

```bash
curl https://api.anthropic.com/v1/sessions/$SESSION_ID/resources/$RESOURCE_ID \
    -H 'Content-Type: application/json' \
    -H 'anthropic-version: 2026-10-21' \
    -H 'anthropic-beta: managed-agents-2026-04-01' \
    -H "Authorization: Bearer $ANTHROPIC_API_KEY" \
    -d '{
          "authorization_token": "ghp_exampletoken"
        }'
```

She sets `SESSION_ID` to the session, `RESOURCE_ID` to the repository resource within it, and replaces `ghp_exampletoken` with her real token, which must be 1 to 4096 characters. The request is a POST. It suits her case because token rotation is currently supported for `github_repository` resources only.